After lunch, a developer at a ferry operator opens a fresh terminal tab to rerun his timetable Q&A prototype, and the program no longer has a credential for Claude. The morning's tab had one. His colleague on Windows wants the same setup.

The morning's command explains it:

```bash
export ANTHROPIC_API_KEY="sk-ant-..."
```

This bash line places a Developer API key in the `ANTHROPIC_API_KEY` environment variable for the current shell session and no other. The Claude SDK and the CLI read that variable automatically, so anything launched from that session finds the key. The quick fix for the new tab is to run the `export` line there too. Making the key available in every new shell is a separate setup, and so is setting it on Windows.